**Q: What goes inside `async_tools` on `anthropic_beta_deployment`? Is it a boolean?**

It is an object rather than a boolean. In the Anthropic Terraform provider, `async_tools` has two optional nested attributes, `disabled` and `enabled`, and the schema lists no fields under either one. The setting controls whether the agent can keep working and respond to messages while its tool calls run, for each session created from the deployment.

```terraform
async_tools = { enabled = {} }
```

A new deployment defaults to `disabled`. With `enabled`, the request gets a 400 if a model that the agent can use does not support async tools. Removing the attribute keeps the current value, so turning async tools off means setting `disabled`.